**Comparison: What Claude Opus 4.8 Did in Three Hackathon Winners**

The three winning projects at Anthropic's Claude Opus 4.8 Build Day hackathon, held on June 13, 2026, gave the model different jobs.

| Project | Subject | Role of Claude Opus 4.8 |
|---|---|---|
| Tekton | 3D reconstruction of historic buildings | Ran all verification |
| Sim Francisco | Synthetic model of San Francisco's population | Wrote the entire front end and back end, and verified the backend's behavior end to end |
| Custom Universe | 3D scenes from phone photos | Built the project end to end and operated the remote NVIDIA H100 that ran the model throughout the hackathon |

**Checking against history.** In Tekton, independent verifier sub-agents graded each reconstruction in isolated context windows, while self-correction loops kept rechecking component placement until all 20 tests passed. The standard for every build was the historical record and its citations. Users can inspect the result through the team's "evidence chain" from source material to verified model: a click on any component shows the origin of the detail and the reason for its placement. Holly Tang and Austin Burgess built this for academic validation, restoration work and cultural preservation, starting with Tang Dynasty architecture and the Notre-Dame spire.

**Checking against demographics.** To verify the model's work, the Sim Francisco team had Claude work alongside a verifier and an adversarial agent. Together they built a backend that reproduced the city's real demographic distributions.

**Researching and integrating.** The Custom Universe team also used Claude to work out which models produced the right output. Claude helped build the pipeline that brings phone-scanned objects, captured with Apple's RealityKit, into the web app. That team advised other builders to use Claude to choose tools, not just to write code.